`USE_BUILTIN_RIPGREP` is a Claude Code environment variable that selects which copy of `rg` (ripgrep) Claude Code uses. Claude Code includes its own `rg`. Setting the variable to `0` makes it use the `rg` installed on the system instead. Exported in a shell before launching `claude`, the value lasts for that terminal session:

```bash
export USE_BUILTIN_RIPGREP=0
claude
```